**Questions and Answers on Slide Design in the pptx Skill**

*Which palettes does the pptx skill in anthropics/skills suggest to Claude?*
It lists ten as inspiration, each with a primary, secondary and accent color: Midnight Executive, Forest & Moss, Coral Energy, Warm Terracotta, Ocean Gradient, Charcoal Minimal, Teal Trust, Berry & Cream, Sage Calm and Cherry Bold. Midnight Executive, for example, combines `1E2761` navy, `CADCFC` ice blue and `FFFFFF` white.

*How large should text be?*
Slide titles are 36-44pt bold and section headers 20-24pt bold. Body text is 14-16pt, and captions are 10-12pt in a muted style.

*How can data be displayed?*
The skill gives three forms. Large stat callouts set big numbers at 60-72pt above small labels. Comparison columns handle before/after, pros/cons and side-by-side options. Timelines or process flows use numbered steps and arrows.

*Why might the preview differ from the finished deck?*
The skill's visual QA renders slides through LibreOffice, while the font names in the .pptx are rendered by the user's PowerPoint. LibreOffice substitutes fonts that it lacks, and some substitutes differ in width, so the overflow or fit seen in the preview may not occur in the real deck.

*Which fonts avoid that mismatch?*
Arial, Calibri, Cambria, Times New Roman, Courier New, Bookman Old Style and Century Schoolbook render true-to-width in QA and ship with Office, so they are meant for body text and wherever fit matters.

*Can headers still look distinctive?*
Yes. Cambria, Bookman Old Style or Century Schoolbook as a serif header, paired with Calibri or Arial as the sans body, gives visual contrast at zero QA risk.